**The Mobile simulators toggle in Organization settings**

**Mobile simulators** is a toggle under **Organization settings > Claude Code** (https://claude.ai/admin-settings/claude-code). On Team and Enterprise plans, an Owner who sees it can turn it off to disable the iOS Simulator pane and Claude's simulator tools for the organization. The pane is a public beta feature of Claude Code Desktop on macOS. The toggle doesn't cover the shell: with it off, Claude can still run commands such as `xcodebuild` and `xcrun simctl`.